**Which request field carries the shell session ID for the Claude bash tool? I can't find one among the tool's parameters.**

No shell session data travels between requests, so there's nothing of that kind to pass. The Claude API is stateless, and the shell behind the bash tool belongs entirely to your application. In practice, your code keeps a single bash process running across tool calls and feeds it each command that Claude requests in a `tool_use` block. Three lifecycle decisions fall to your application as a result: when the session starts, how long it lives, and when it gets restarted. Continuity from one command to the next comes from that long-lived process on your side.